A leaked token does limited harm when it expires quickly, but a short lifetime cannot make up for a weak signer. Anthropic accepts a workload's identity on the strength of a JWT from your identity provider, so the whole arrangement is no stronger than that provider. Defense in depth therefore comes from adding the provider's own controls, such as audit logging, conditional access, and workload identity binding. This caution applies to Workload Identity Federation for the Claude API, which does not amount to a complete security solution by itself.